**Q: New to the TypeScript Agent SDK here. When Claude needs to check something with my user partway through, what data do I get to build the dialog from?**

Claude uses the built-in `AskUserQuestion` tool, which asks the user clarifying questions during execution. Its input type looks like this:

```typescript
type AskUserQuestionInput = {
  questions: Array<{
    question: string;
    header: string;
    options: Array<{ label: string; description: string; preview?: string }>;
    multiSelect: boolean;
  }>;
  answers?: Record<string, string>;
  annotations?: Record<string, { preview?: string; notes?: string }>;
  metadata?: { source?: string };
};
```

Only `questions` is required at the top level. Every entry supplies the question text, a header, a `multiSelect` boolean and a list of options. Each option has a `label` and a `description`, with an optional `preview`. The `answers`, `annotations` and `metadata` fields are optional.